An organization that wants only a few people to try Claude's Microsoft 365 connector can limit access to chosen users or groups and widen the circle step by step. Two things come first: the connector is enabled (by an Owner in organization settings on Team and Enterprise plans, whereas individual plan users connect directly), and a Microsoft Entra Admin finishes pre-consent setup. The control that limits who gets in, and the recommended approach for such a pilot, is Microsoft Entra Enterprise App assignment.